# Worked example: switching an Amazon EKS install of self-hosted Claude Managed Agents to `runc`

An operator runs self-hosted Claude Managed Agents on Amazon EKS, with `platform` set to `eks` in `cma-values.yaml`, the values file for the sandbox Helm chart. Sandboxes have been using the `gvisor` class. The replacement sandbox nodes can run neither gVisor nor Kata, so the operator moves to `runc`, the standard container runtime. The new nodes are already labeled, tainted and reserved for sandboxes, and a Kubernetes RuntimeClass named `runc` has been applied.

The first edit names that class in `cma-values.yaml`:

```yaml
runtimeClass:
  name: runc
  create: false
```

Setting `create` to `false` tells the chart on EKS not to create a RuntimeClass itself.

Timing comes next. On an existing EKS install, upgrading the chart this way removes the `gvisor` class. Two sessions that use it are still in progress, so the operator holds off until both are finished with.

From the top directory of the archive that matches the server's release, the operator then runs:

```bash
helm upgrade cma kubernetes/chart --namespace cma -f cma-values.yaml --wait
```

A first-time install would have used `install` here, with the `runc` setup done before the last `helm install`.

To test the change, the operator runs a session, which starts a sandbox, and inspects the cluster:

```bash
kubectl get runtimeclass runc
kubectl -n cma get pods -l anthropic.com/role=sandbox \
  -o custom-columns=NAME:.metadata.name,RUNTIME:.spec.runtimeClassName,NODE:.spec.nodeName
```

The first output lists `runc` as the handler. In the second, the session's pod has `runc` in the `RUNTIME` column and a reserved sandbox node in the `NODE` column.